A woman has taken over her brother's shop of printed tote bags and mugs. Scrolling through the products in Printify, she sees that some descriptions run to one line and others repeat each other word for word. She has one free evening and no idea where to begin.

She can ask Claude which products need better text, which is the request the `check-pod-products` skill is meant for. The skill belongs to the Print on Demand Listings for Etsy plugin in the Claude marketplace, and "pod" is short for print on demand. It checks print on demand products in Printify for four problems: standard titles, missing tags, thin descriptions and copied text. It then lists what to fix first, which gives her an order of work for the evening.